**Q: I haven't touched a fax in years, so I'm curious. What sort of paperwork would people actually send through the Fax.Plus plugin in Claude?**

The Fax.Plus listing in the Claude marketplace gives three examples of documents that users send: a signed contract, a patient referral and an insurance form. They appear in this sentence: "Whether you're sending a signed contract, a patient referral, or an insurance form, Fax.Plus lets you manage your fax communications directly from Claude without switching apps." The three are illustrations of use. More generally, Fax.Plus is a plugin for secure, cloud-based fax that lets you send faxes with attachments through natural conversation with Claude.